"No Message Loop At All" is the first common mistake listed in the Zoom plugin's Windows Video SDK guide. The program calls `joinSession()` and then sleeps until a `g_joined` flag changes. The wait never ends, because the loop processes no Windows messages, so Zoom Video SDK callbacks never fire.

```cpp
// WRONG - callbacks will never fire
sdk->joinSession(context);

while (!g_joined) {
    Sleep(100);  // No message processing!
}
```